**Q: I'm new to the Compliance API. If I download a Claude Doc that has three text tabs, do I get one big Word document?**

No, you get three Word files inside a ZIP archive. A Claude Doc is an Artifact whose `artifact_type` is `claude_docs`, and the Download Code Artifact Content endpoint returns it only when the request sets `multi_file_format=zip`:

```bash
curl "https://api.anthropic.com/v1/compliance/apps/code/artifacts/$ARTIFACT_ID/content?multi_file_format=zip" \
    -H 'anthropic-version: 2026-10-21' \
    -H "Authorization: Bearer $ANTHROPIC_COMPLIANCE_API_KEY"
```

The ZIP holds one Word file per text tab, in tab order, named `NN-<tab id>.docx`. `NN` counts from `01`, so your files begin with `01-`, `02-` and `03-`. A Doc with only one text tab yields a single file called `01-document.docx`. Don't look for a `files.json` index, because a Claude Doc's ZIP has none.